The `/demand-draft` skill in Anthropic's litigation-legal plugin labels each citation in a demand letter draft with where it came from. Citations retrieved through a legal research connector get `[Westlaw]`, `[CourtListener]`, `[Trellis]`, `[Descrybe]` or the specific MCP tool name. Those surfaced by web search get `[web search — verify]`. Those the model recalled from training data get `[model knowledge — verify]`. Citations supplied in the intake or in the seed doc, the template letter, get `[user provided]`.